Every analyst at Priya's consulting firm keeps a private text file of instructions to paste into Claude whenever they work with the team's document server. New hires start with an empty file and write theirs from nothing. Priya maintains that server, which uses the Model Context Protocol (MCP), and she wants the good instructions to live in one place.

MCP prompts fit this need. Besides tools and resources, an MCP server can define prompts: pre-written, high-quality instructions that work as carefully crafted templates. An MCP client, meaning the application connected to the server, can use one of these prompts instead of writing its own from scratch. In her Python server, Priya defines each template as a function under the `@mcp.prompt` decorator, gives it a name and a description, and returns the messages for Claude.